**`mcp-publisher login dns --private-key` with Ed25519**

`mcp-publisher login dns` accepts a local Ed25519 private key through `--private-key` to authenticate to the official MCP Registry (in preview) against the TXT record on the domain's apex. The key value is pulled out of `key.pem` with `openssl pkey`, and the command runs once the record has propagated:

```bash
MY_DOMAIN="example.com"

PRIVATE_KEY="$(openssl pkey -in key.pem -noout -text | grep -A3 "priv:" | tail -n +2 | tr -d ' :\n')"
mcp-publisher login dns --domain "${MY_DOMAIN}" --private-key "${PRIVATE_KEY}"
```

OpenSSL 3.0 or later is required for Ed25519. On macOS the system `openssl` is LibreSSL, so install `openssl@3` with Homebrew and call that binary explicitly.